The Common Room contact-actions skill, part of Anthropic's knowledge-work-plugins repository, includes a table of run failures and their fixes for Claude to use when reporting results. For "Missing email or phone", it gives two options: skip the contact, or find and save the detail first. For "Provider quota reached", where the provider is a connected tool such as Outreach or Salesloft, it says to wait for the reset and then rerun the failed contacts.